This command removes the second Compose project during a no-gap Docker Compose change for a Claude Enterprise MCP tunnel, where `NEW` is the shell variable that holds that project's name:

```bash
docker compose -p "${NEW:?}" down
```

Run it before you try again whenever a check in steps 2–4 fails. Those checks are the new proxy's log showing `mcp-proxy listening`, the new tunnel client's log showing `relay authenticated` with no `at capacity` line, and tool calls from Claude completing with no failure.